**Our MCP interest group is pretty informal. Do we really need a charter, or is that only for working groups?**

You need one. The Model Context Protocol (MCP) community requires a charter from every working group and from every interest group, and that charter has to follow the official MCP group charter template. Being an interest group does not exempt you from either the charter or the template.

What changes for you is how much of the template is mandatory. Sections marked **(WG only)** are required for working groups and optional for interest groups. The template is the file `.github/CHARTER_TEMPLATE.mdx` in the `modelcontextprotocol/modelcontextprotocol` GitHub repository, and the Security charter is a completed interest group example.